"Who does what, and with which tool?" asks the lead engineer at a regional dental-lab network. She wants staff in claude.ai to look up crown orders on an MCP server inside the company network, and she runs the Kubernetes cluster but isn't an Owner in claude.ai.

An MCP tunnel in Claude Enterprise fits, and its setup is split between two people. The engineer deploys the tunnel stack, whose pods run the tunnel client and the proxy, using Helm, Argo CD, `kubectl apply`, or Kustomize. She runs the commands in bash or zsh. Someone with the Owner or Primary Owner role does every step in claude.ai, such as creating the tunnel and its tokens.

If the lab had only a Linux host and no cluster, she would set up the tunnel with Docker Compose instead.